**Checking production every day without starting a debugging session**

To have a production environment checked once a day with no one launching the check, a developer needs something that runs automatically and passes the work to Claude. In the Claude with Amazon Bedrock course, that piece is a GitHub Action. It fires daily, and Claude receives the whole debugging process rather than one part of it, which removes the need to debug those errors manually.